**Q: I flipped on Claude in Chrome for our Enterprise org yesterday and nobody has mentioned it. Shouldn't they have gotten an email or something?**

No message goes out. When an owner enables the Claude in Chrome browser extension for an Enterprise organization, users are not automatically notified. Your colleagues may simply not know that it's available. You may want to announce it through your own internal channels, such as whatever you normally use for tool rollouts. It helps to mention how people get the extension, since their browsers still need it: either you deploy it through your Chrome management tools, or they install it from the Chrome Web Store.